**Turning case documents into a dated timeline**

Litigation documents mention dated events, sometimes the same event more than once, and those events matter to different degrees under the theory of the matter. Claude Cowork can pull them from uploads and from the document sources the user has declared, de-duplicate them and label their significance, either from scratch or as an update. The Litigation Legal plugin offers this as the skill `/chronology`.